An agent that needs to know what its OpenShell sandbox has recently been refused can get a newest-first list of network and L7 denials. The entries are raw shorthand log lines, which need no parsing into structured fields. Timestamp, class, severity, action, host/port, binary and policy name appear on every line, and denied events add a short reason. NVIDIA's Policy Advisor guide for OpenShell v0.1.2 names the call on `http://policy.local`:

```
GET /v1/denials?last=10
```